The booking assistant for a climbing gym began as a prototype built on one of Anthropic's client SDKs. Its developer is now rewriting it with a plain HTTP library so that it can run inside a small gateway service, and she is listing what the SDK had been doing on her behalf.

One item on that list is the API version. The Claude API requires every request to carry an `anthropic-version` header, whose value is a date that identifies an API version:

```
anthropic-version: 2026-10-21
```

The prototype never mentioned this header because Anthropic's client SDKs set it automatically. Hand-built HTTP requests get no such help, so the gateway has to add the line itself. She puts it in the one function that builds outgoing requests, where every call to Claude picks it up.